`input` is the object inside a `tool_use` block, Claude's tool call in a Messages API response, that holds the arguments for the tool identified by `name`. Claude fills it in. In an example with `claude-opus-5-6`, the user asked "What should I pack for Lands End today?" and the call to `get_weather` came back with San Francisco as the `city`.

```json
{
  "type": "tool_use",
  "id": "toolu_01T1x1fJ34qAmk2tNTrN7Up6",
  "name": "get_weather",
  "input": { "city": "San Francisco" }
}
```